**Comparison: What `:admin` Changes in Zoom's Classic OAuth Scopes**

Many of Zoom's classic OAuth scopes (named permissions, each with a list of associated APIs) come in pairs, one plain and one ending in `:admin`. The classic-scopes reference in the Zoom plugin of anthropics/knowledge-work-plugins shows that the suffix has a different effect from pair to pair.

| Pair | Plain scope | `:admin` scope | API lists |
|---|---|---|---|
| `mail:write` | Read and write the user's own mailbox content | Read and write all mailboxes' content under the account, plus account-level settings | Same |
| `marketplace_app:read` | "View your marketplace app information" | "View marketplace app information for the account" | 5 versus 7 |
| `marketplace_custom_fields:read` | "Read custom field values" | "Read custom field values" | Same, 1 API |
| `marketplace_entitlement:read` | "View entitlements" | "View entitlements" | Same, 2 APIs |

In the mail pair, the description widens from one user's mailbox to every mailbox in the account.

The marketplace app pair is the one in this table where the API list grows. `marketplace_app:read` covers Get information about an app, Get a user's app requests, Validate an app manifest, Export an app manifest from an existing app, and Get webhook logs. `marketplace_app:read:admin` keeps all five and adds List apps and Get an app's user requests.

For custom fields and entitlements, both the description and the API list match across the pair. `marketplace_custom_fields:read` and `marketplace_custom_fields:read:admin` are each associated with one API, Get user's custom field values. `marketplace_entitlement:read` and `marketplace_entitlement:read:admin` each list two: Get app user entitlements and Get a user's entitlements.